Kwame volunteers to look after a small Model Context Protocol (MCP) discussion community. Last month it held no call, though one long and detailed conversation ran in the channel. He worries that the group has been too quiet.

His group is an MCP Interest Group, the kind that collects problems through discussion, and SEP-1302, a proposal created on 2025-08-05, sets its activity expectations. An Interest Group should have at least one substantive thread or conversation per month, and/or a live meeting attended by 3 or more unaffiliated individuals.

Because the two are joined by "and/or", last month's substantive conversation meets the expectation without a meeting. If Kwame relies on a live meeting instead, it needs at least three unaffiliated attendees. SEP-1302 is a Final historical record, so later changes do not appear in it.